**Q: I'm new to this. What details identify my bucket when I configure customer-owned storage for a Claude user profile on Google Cloud?**

Two values, both strings, which together form a `BetaGoogleManagedBucketReference` in the Claude API's beta Google-managed data controls. The `bucket_name` field is the bucket's Cloud Storage name. The `project_number` field is the number of the Google Cloud project that holds the bucket, written in decimal; although it is a number, you send it as a string. Place this object under a region code in the `buckets` map of the `storage` control with type `enabled`, in a request to `POST /v1/user_profiles/{user_profile_id}/providers/google/data_controls`. Each bucket can serve only one region.